**Glow and the Claude Compliance API**

Glow ingests the activity feed of Anthropic's Claude Compliance API to complete its picture of AI adoption and security posture across an organization's Claude workspace. This enables consistent governance and security controls across every form of Claude adoption, from individual users to managed deployments and agentic integrations. The Compliance API is available to Claude Enterprise plans and Claude Platform customers. For Claude Enterprise, its activity feed covers user logins, admin actions, and configuration changes.